The Claude Enterprise Compliance API local session list accepts `created_at.gte` to return sessions created since a date. This cURL request asks for up to 100 sessions from July 1, 2026 onward:

```bash
curl --fail-with-body -sS -G \
  "https://api.anthropic.com/v1/compliance/apps/sessions/local" \
  -H "x-api-key: $ANTHROPIC_COMPLIANCE_ACCESS_KEY" \
  -H "anthropic-version: 2026-10-21" \
  --data-urlencode "created_at.gte=2026-07-01T00:00:00Z" \
  --data-urlencode "limit=100"
```

The response holds `next_page` and a `data` array. Each object has `type` set to `"compliance_local_session"`, plus `id`, `organization_uuid`, `workspace_id`, `user` (containing `id` and `email_address`), `product_surface`, `created_at`, `updated_at`, and `tags`.